Letting a user choose more than one labeled option in a Model Context Protocol (MCP) `elicitation/create` form takes an array field. Under version 2026-07-28, `type` is `"array"`, and the options sit inside the mandatory `items` object under `anyOf`, each with a `const` value and a `title` label. The top-level `oneOf` keyword belongs to the titled single-select schema and is not part of this shape. A `title`, `description`, `minItems`, `maxItems` and a string-array `default` may be added. MCP names the schema `TitledMultiSelectEnumSchema`.